**When Claude's words arrive inside a thinking block**

Async tools on the Claude Messages API let an application answer a slow tool call at once with a `tool_result` whose `status` is `"running"`, and deliver the outcome later. Claude calls the wait tool, `wait`, when it has nothing left to do or say until an outcome arrives. This arrangement produces a common sequence: one job finishes, Claude writes a report about it, and then Claude calls `wait` because a second job is still going. The report is therefore text that comes before a tool call.

That position matters. Some Claude models can return text written ahead of a tool call, `wait` included, as a `thinking` block rather than a `text` block. On those models the block has no content when `thinking.display` is left at its default. An application that displays only `text` blocks shows the user nothing, although Claude did write a report.

The remedy is to make the report a tool call. An application that has to show these reports gives Claude a custom tool whose job is to send the user a message, for example one named `send_to_user`. The pattern isn't tied to any single model.

Such a tool raises the odds without settling the matter. It works together with the recommended text for answering a wait call, and the two make it more likely that a reply or report reaches the application. Claude remains able to write ordinary text and follow it with `wait`. The recommended wait-answer text is less effective on Claude Fable 5 than on the other models.